Connections come in two kinds in Claude Platform OAuth (beta), and both are records of a link to your app with IDs beginning `ocon_`. A customer's connection joins the customer's Claude organization to one of your user profiles, the records in your organization that stand for customers. A sign-in connection joins an individual person's Claude account to your app.